Tomás built a reporting workflow that ran well in Claude Code, where it picked up the Python library it needed. He now wants his company's backend to run the same workflow through the Claude API and assumes the library will be fetched there too.

It won't be. His workflow is a skill, a folder with a skill.md file and scripts, and package handling differs by product. Claude and Claude Code can install packages from standard repositories (Python PyPI, JavaScript npm) when loading skills. API Skills cannot install additional packages at runtime, so all dependencies must be pre-installed in the container.

Before moving the skill, Tomás lists every package his scripts import and confirms that each is already in the container. Skills are in beta both for Claude Code users and for API users using the code execution tool.